**I've got `autoCompactWindow` in settings, a size on `--autocompact`, and an env var. Which one does Claude Code actually use?**

All three set how full context gets before Claude Code compacts automatically. From strongest to weakest:

1. The `CLAUDE_CODE_AUTO_COMPACT_WINDOW` environment variable beats both of the others, unless Claude Code ignores the variable's value.
2. A size passed to the `--autocompact` flag overrides the setting for that one session.
3. The `autoCompactWindow` setting is the one both of these override.

In your setup the environment variable decides, provided its value isn't ignored. For a one-off session with a different window, the flag lets you leave your settings file as it is.